A platform engineer named Tomás has typed his endpoint details into Claude Desktop and wants proof that they work before he hands the setup to a colleague. His team uses two providers, a gateway and Vertex AI, and he wonders whether one check covers both.

In Claude Desktop's in-app configuration window for third-party inference, the **Test connection** button sends a test request to the inference endpoint. That suits his gateway setup. There are two exceptions where the button does not send that request: some credential kinds of the **Vertex AI** provider, and in-app Google sign-in for Claude Models on Google Cloud (Anthropic managed). If Tomás's Vertex AI setup uses one of those credential kinds, he checks the connection by sending a message in Claude Desktop instead.